After a brief queue outage, an on-call engineer at a webinar business finds that several Zoom notifications vanished: her handler had replied "ok" before saving them.

The `ingestWebhook` example in the Zoom plugin (anthropics/knowledge-work-plugins) orders the steps the other way. A request that fails verification gets 401 `invalid_signature`. Otherwise the handler makes a durable write first, publishing to `zoom.webhook.raw`, and only then acknowledges with 200.

```ts
if (!verifyWebhook(raw, ts, sig, secret)) return res.status(401).send('invalid_signature');

try {
  // durable write first, then ack
  await queue.publish('zoom.webhook.raw', req.body);
  return res.status(200).send('ok');
} catch {
  // non-200 triggers Zoom retry for at-least-once delivery
  return res.status(503).send('queue_unavailable');
}
```

When the queue write fails, the reply is 503 `queue_unavailable`. According to the example's comment, a non-200 response triggers Zoom's retry, which gives at-least-once delivery.